**Q: I assumed the skills in the Lawve AI library were machine-generated prompts. Is that right?**

No, that doesn't match how the plugin is described. According to the Lawve AI listing in the Claude marketplace, the legal AI skills in its library are written by three groups of people: practicing lawyers, in-house counsel and legal technologists. The listing also calls the library curated and describes each skill's instructions as practitioner-authored. A skill here is a set of instructions for a specific legal workflow, such as legal drafting, and the plugin lets you preview those instructions from inside Claude so you can read what the author wrote.